**Do I need to trim tool results myself before they reach the agent? One of my log-search MCP tools can return a few hundred thousand characters.**

Claude Managed Agents already handles that case. When a tool returns more than 100,000 characters (roughly 25,000 tokens), the output is automatically offloaded to a file in the session's sandbox. The agent receives a truncated preview along with the path of that file. If it needs more than the preview shows, it can open the file with the built-in `read` tool and get the full content. No configuration is required, so you don't have to add a field to the agent or the session for this. A 300,000-character log result would reach the agent as a preview and a path.